**Two things to have before delegating a task**

Elena, a freelance translator, hears a colleague describe handing Claude an entire multi-step job and coming back to finished documents. She wants to try it during a long flight and wonders whether her account and setup qualify. The feature is Claude Cowork, and it has two basic requirements. First, it needs a paid Claude subscription: Cowork is available only on Pro, Max, Ultra, Team, and Enterprise plans. Second, it needs an active internet connection throughout the session, so a flight with no connection is the wrong place to plan on using it. If Elena is not on one of those five plans, she needs to move to one first. Tasks that touch her local files, browser, or computer additionally need the Claude Desktop app for macOS or Windows, open and connected.